An agent that builds full-stack applications needs a precise statement of the target: what the app is for, which stack to use, which endpoints and request/response schemas the API exposes, how data is modeled, what the UI contains and which tests must be written. In the Long-Horizon Coding Agent Demo, an archived Anthropic repository from AWS re:Invent 2025, that statement lives in `BUILD_PLAN.md`. The project's README ranks it above every other project file in importance because it defines exactly what gets built. The default Canopy app ships a full worked version at `prompts/canopy/BUILD_PLAN.md`.